Fatigue alongside coded anemia, dizziness alongside coded vertigo and headache alongside a coded neck injury never receive codes of their own on an outpatient claim, since each is part of the diagnosis already coded. The case is different when a symptom brought the patient in and no diagnosis was established by the end of the visit. Then the symptom, such as joint pain (M25.5xx) or low back pain (M54.5x), is listed first. The icd10-cm-skill, from Anthropic's Claude for Healthcare plugin, states this rule and says a symptom is coded at no other time.